**`agent` and `environment_id`: starting a delegating agent**

`agent` and `environment_id` are the two arguments that open a multiagent session in Claude Managed Agents (beta) with the Python SDK. The first identifies the agent that will delegate, and the second identifies the environment.

```python
session = client.beta.sessions.create(
    agent=lead_agent.id,
    environment_id=environment.id,
)
```

Subagents aren't named in the call. The lead agent hands work, as needed, to the saved agents in its `subagents.predefined_agents` list. It can also delegate to inline agents, which are unsaved agents it defines while handing out work, unless they have been turned off.